**Q: Inside an `AsyncStreamResponse.Handler` for a Claude stream, how do I get hold of the real exception so that I can rethrow it?**

The Anthropic Java SDK passes the failure to `onComplete(Optional<Throwable> error)`. When the `Optional` holds a value, `error.get()` returns the `Throwable`, and you can wrap it in a `RuntimeException`. The handler's other method, `onNext(RawMessageStreamEvent chunk)`, receives each streamed event. With an `AnthropicClient` called `client` and a `MessageCreateParams` called `params`:

```java
client.async().messages().createStreaming(params).subscribe(new AsyncStreamResponse.Handler<>() {
    @Override
    public void onNext(RawMessageStreamEvent chunk) {
        IO.println(chunk);
    }

    @Override
    public void onComplete(Optional<Throwable> error) {
        if (error.isPresent()) {
            throw new RuntimeException(error.get());
        } else {
            IO.println("No more chunks!");
        }
    }
});
```

Test `error.isPresent()` first, since the `Optional` is empty when the stream ends without a failure.